**base64url decoding of a Claude Tag identity token**

base64url is the encoding of a JWT payload, including the identity token that Claude Tag presents through Federated agent access. A plain `base64 -d` often fails on it. While debugging, this command decodes the middle segment of a captured token stored in `$TOKEN` and prints its claims:

```bash
python3 -c 'import base64,json,sys; p=sys.argv[1].split(".")[1]; print(json.dumps(json.loads(base64.urlsafe_b64decode(p + "=" * (-len(p) % 4))), indent=2))' "$TOKEN"
```

Decoding verifies nothing about the token.